Linked cloud account coverage is fixed by what you link to your Anthropic organization. A linked cloud account is one that you have proved you administer, so that programs you're approved for can apply in it. The mapping is:

- **AWS account:** Amazon Bedrock and Claude Platform on AWS
- **Google Cloud project:** Claude Models on Google Cloud (Anthropic managed) and Claude Models on Google Cloud (Google managed)
- **Azure subscription:** Claude in Microsoft Foundry

The platforms covered are the ones inside the linked account, project, or subscription.